On native Windows, Claude Code's shell tool is either Bash or PowerShell, depending on what is installed on the machine. PowerShell serves as the shell tool when a particular piece of software is missing, and the Bash tool becomes usable once that software is present. The software is Git for Windows, and installing it is recommended for native Windows. People who run Claude Code in WSL can skip it.